One verbose reply early in an agent loop keeps costing money on the Claude API, since each token of it returns as input on all the turns that follow. The first charge is also the steepest per token: on Claude Fable 5.2, Claude Fable 5.1, Claude Opus 5.5, Claude Sonnet 5.5, and Claude Haiku 5.5, an output token costs five times as much as an input token. The lever that addresses both charges is asking the model for shorter answers.